**`workflows.max_agents_per_run`: default and effect**

The setting `workflows.max_agents_per_run` belongs to dynamic workflows (beta) on a self-hosted Claude Managed Agents server. It determines how many agents each new workflow run can start, a run being the background execution of an agent-written script. With the defaults, one run can start 1,000 agents, and a run can last about a day. Lower the value in the settings file and apply the change to get smaller runs.